**A gateway named in user settings yields to managed settings**

`forceLoginMethod` and `forceLoginGatewayUrl` in `~/.claude/settings.json` (supported in Claude Code v2.1.295 or later) name a Claude apps gateway, the self-hosted service between Claude Code and a model provider, only on machines without managed settings. Claude Code ignores that user-level gateway once an administrator's settings reach the machine. Any of these delivery routes triggers it: a managed settings file, a macOS plist, a Windows HKLM policy, or a policy helper.